The default workspace is where Anthropic stores the endpoints of organization webhooks, a beta feature of the Claude API managed under `/v1/organizations/webhooks`. An endpoint is a URL that receives events about your organization. When the default workspace uses a customer-managed encryption key, Anthropic uses that key to encrypt three values on each endpoint: `name`, `description`, and the signing secret that you verify deliveries with. Other fields, `url` among them, are not encrypted with your key.